**`status` and `period` in `SpendLimitIncreaseRequest`**

`status` and `period` are two enumerated fields of the Claude API's `SpendLimitIncreaseRequest` object, which represents a request for a higher spend limit. `status` (type `SpendLimitIncreaseRequestStatus`) takes one of three values: `"approved"`, `"denied"` or `"pending"`. `period` (type `SpendLimitPeriod`) also has three possible values: `"daily"`, `"weekly"` or `"monthly"`. The Deny Spend Limit Increase Request endpoint returns both fields in its response.